Not every slash command survives the trip from a phone or browser to a Claude Code session running on your computer. Remote Control treats some commands as local-only, meaning they have no effect when entered from the mobile app or the web; `/resume` and `/claude-api` belong to this group. The skill behind the second one remains within reach, since Claude may load the `/claude-api` skill on its own there.